**`settings.read` hooks in Claude Code mods**

`settings.read` is a hook that a mod, which attaches hooks to Claude Code events, can use to work with settings. Claude Code 2.1.304 changed these hooks so that they receive each settings layer and rewrite the merged settings. As a result, a managed mod can make an organization's setting a ceiling. This includes `cleanupPeriodDays`, the value that the retention sweep uses.